**Why the outline comes before the slides**

Ten to twenty slides of interlocking content are costly to rebuild when an early one, such as slide 4, turns out to be wrong. Changing a list of slide titles and one-line content notes costs little, so Claude is told to present that outline and wait for approval before creating slides. Taste calls the user likely has an opinion on can go through the `ask_user_question` tool: grouping competitors by business model, segment or posture, and showing positioning as a 2×2 matrix, radar or tier diagram. This is Phase 2 of Anthropic's `competitive-analysis` skill in anthropics/financial-services.